Organization instructions are a Claude Enterprise feature that lets admins inject standing guidance into every Claude conversation across the organization. They work effectively as a system prompt that reflects the team's norms, best practices and guardrails. Their leverage comes from where the guidance appears: in the product, at the moment of use, rather than in documentation that users have to go and find. That placement lets admins shift user behavior without adding friction.